**How speed-to-lead treats pricing in replies**

The speed-to-lead skill in Anthropic's Small Business plugin tells Claude to give pricing direction, not a number, when drafting replies to leads. Its gotchas file gives two reasons. A number emailed under the owner's name is a commitment the prospect will hold them to, and pricing depends on things the model cannot see, such as access, unit age and what the crew finds. If a draft does name a price, it carries a flag in the digest, the owner's summary of inquiries and drafts, so the owner sees it before approving.